# Timeline: The 2026 Rollout of Claude's Enterprise-Managed Authorization

Enterprise-managed authorization lets an organization's admins provision Model Context Protocol (MCP) connectors, which bring context from work tools into Claude, through an identity provider (IdP). Two dates mark its rollout.

**June 18, 2026: announcement and beta.** Anthropic announced that admins could provision MCP connectors for their whole organization through their IdP, with users getting access automatically on first login and authorization configured centrally. The feature opened in beta for customers on the Claude Team and Enterprise plans, and those customers had to apply for access.

- Okta was the supported identity provider, and Anthropic said support for additional ones was coming soon.
- Seven MCP providers supported the feature at launch: Asana, Atlassian, Canva, Figma, Granola, Linear, and Supabase. Slack was listed as coming soon.
- Anthropic named HubSpot, Ramp, and Webflow among the Claude customers rolling it out across their teams.

**August 24, 2026: general availability.** In an update, Anthropic said enterprise-managed authorization was now generally available.

- Datadog, Notion, and Slack had gained support, so Slack moved from the coming-soon list to the supported list.
- The seven launch providers remained supported, which brought the named supported providers to ten.
- Exa, Miro, and Zoom were described as coming soon.